A product team building a Claude travel-itinerary agent likes browsing tool calls as cards and viewing score charts after an eval run. They want that richer viewer stored in their repo with the eval, so it travels with the project.

The claude-api skill's `/claude-api build-eval` workflow has two report builders. The full viewer consists of `build-report.mjs` plus its `lib/` directory, about 1 MB together. It is not always on disk, so it can be copied into the committed eval directory only when present. A quick check settles it:

```bash
R="<base directory>/shared/evals/report"
[ -f "$R/build-report.mjs" ] && echo "full viewer present"
```

`<base directory>` is the base directory shown when the skill loads. If the file is there, the team copies both `build-report.mjs` and `lib/`. If it is missing, the alternative is `build-report-lite.mjs`, which is 15 KB and has no dependencies.